# `stop_sequences` in a Message Batch request

`stop_sequences` is an optional array of strings in the `params` of a Claude Message Batch request. Each string is a custom text sequence that causes the model to stop generating. On a match, the response `stop_reason` is `"stop_sequence"` and the response `stop_sequence` contains the matched string. A model that naturally completes its turn produces a `stop_reason` of `"end_turn"`.

```json
"stop_sequences": ["END"]
```